# Lab notebook (hypothetical): three days of hunting a cheaper Claude configuration

Goal: move our app off an older Claude model at lower cost and equal or better eval quality. Tiers A and B are new-generation, A above B. A cell is a tier plus an effort level. The quality floor was registered before any probe.

**Monday.** Both tiers survived the cost-plausibility screen, so the walk enters at A/low, the highest plausible tier at low effort. It passed, but the margin over the floor is inside the noise bar from our baseline repeats. No promotion yet: near the floor a cell needs n >= 2. A measured winner elsewhere scored 11 of 20 and later 6 of 20 on an identical configuration, and a false pass would prune the real winner, with the final confirm noticing only once those cells are gone.

**Tuesday.** The second run passed. A/low is now the incumbent and its cost is c*. I crossed out A/medium and A/high unrun. They cost more than A/low, so neither can displace it, pass or fail, even if quality moves oddly with effort. Next is one tier down, and from here only cells projected under c* get run.

**Wednesday.** Projected B/low as B's token prices times the profile banked from A/low, a low-effort cell matching a low-effort candidate. Had the incumbent been running at higher effort, its profile would have been the wrong input, overstating the candidate by roughly the effort ratio. One measured case read 2.8× too high that way, and the effort-matched figure turned out cheaper than the incumbent. B/low projects under c*, so it is queued.